Correction is level 1 of the four Community Impact Guidelines, the graded consequences in the Code of Conduct of anthropics/claude-tag-plugins. It applies to the use of inappropriate language or other behavior deemed unprofessional or unwelcome in the community. The consequence is a private, written warning from community leaders that clarifies the nature of the violation and explains why the behavior was inappropriate. A public apology may be requested as well.